A team running Claude on Foundry gains nothing from a ranked saving that depends on a feature its platform lacks. The same holds for Bedrock, Vertex, Claude Platform on AWS, and Claude Models on Google Cloud (Anthropic managed), since first-party availability cannot be assumed to carry over to any of them. Support is verified before any sizing begins. Cost levers that fail the check are still reported, with the availability reason attached, in the list called "skipped".